**The `-e` flags in a spawn script's `docker run`**

The `docker run --rm` command in a Claude Managed Agents (beta) spawn script, which launches a self-hosted sandbox for one session, names exactly five variables with `-e`:

```bash
exec docker run --rm \
  -e ANTHROPIC_SESSION_ID -e ANTHROPIC_WORK_ID \
  -e ANTHROPIC_ENVIRONMENT_ID -e ANTHROPIC_BASE_URL \
  -e ANTHROPIC_WORK_SECRET \
  -v "/host/outputs/$ANTHROPIC_SESSION_ID":/workspace \
  your-image
```

The environment key is absent on purpose and remains on the host, while the sandbox's worker authenticates using the work item's secret. Should you swap `docker run` for another launcher, forward those five variables only, never the script's full environment.